Elena is drawing an organisation chart for a utility company's customer service department and needs to see which groups sit above and below the billing group. Her director also wants that group relocated. The Zoom Contact Center API exposes parent-child relationships between teams, and the Zoom plugin in Anthropic's knowledge-work-plugins repository lists three operations for them in its endpoint inventory.

```
GET   /contact_center/teams/{teamId}/children  getTeamChildTeams
GET   /contact_center/teams/{teamId}/parents   getTeamParentTeams
PATCH /contact_center/teams/{teamId}/move      moveTeam
```

To look downward, Elena calls the `children` path with the billing team's ID and gets its child teams. The `parents` path looks upward and lists its parent teams. Relocation has a dedicated call, PATCH on the `move` path, which is distinct from the ordinary team update at PATCH `/contact_center/teams/{teamId}`. All three paths are appended to `https://api.zoom.us/v2`.